A support engineer for a remote cooking-class business is reading browser logs from a customer whose class kept dropping. The log shows the numbers 2, 4 and 3 next to the words "Meeting status", and he needs to translate them.

According to the Pattern 3 example in "Retrieve Meeting Details and Subscribe to Events", a guide in the partner-built Zoom plugin in anthropics/knowledge-work-plugins, the Zoom Meeting SDK `onMeetingStatus` event uses four status codes: 1 means connecting, 2 means connected, 3 means disconnected and 4 means reconnecting. The example listens like this:

```javascript
ZoomMtg.inMeetingServiceListener('onMeetingStatus', (data) => {
  console.log('📊 Meeting status:', data);
  // status: 1=connecting, 2=connected, 3=disconnected, 4=reconnecting
});
```

Read with that key, the customer's sequence of 2, 4, 3 shows a session that was connected, then reconnecting, and finally disconnected.